**Q: People at one of our branch offices keep saying an app feels worse for them than it does at headquarters. Is there a way to check that with the Zscaler plugin in the Claude marketplace?**

Two components of the Zscaler plugin address this. The `zdx-compare-location-experience` skill compares digital experience across locations, departments and geolocations, using data from ZDX, the digital experience product in the Zscaler platform. It identifies which offices or regions have the best and worst experience for specific applications, which matches your branch-versus-headquarters question. The `/compare-locations` slash command makes the same kind of comparison with ZDX, across locations, departments or geolocations.